**When a project tag starts counting**

A project tag, such as `cost_code` set to `CC-4410` on a claude.ai project, counts in Claude Enterprise usage and cost reports only from the time it is set. Tag a project before work starts in it. Removing a tag leaves a lasting gap: usage that occurs while the project has no value for that tag key stays untagged, even once the tag is set again. The Admin API for setting project tags is in beta.